Version 10.0.1 of the Anthropic C# SDK, released on 2025-11-18, contained four breaking changes, meaning changes that can require existing code to be updated:

- The client used `DateTimeOffset` instead of `DateTime`.
- The service namespaces were flattened.
- Some types were given improved names.
- Null began to be interpreted as omitted in some properties.

The renaming affected only some types, and the new null handling applied only to some properties.